**How srt matches and ranks network request rules**

The Anthropic Sandbox Runtime (srt), a beta research preview for restricting what processes can reach, can judge individual web requests as well as whole domains. Its request-rule lists sit under `network` and are named like the filesystem lists: `allowRead`, `allowWrite`, `askRead`, `denyRead`, `denyWrite`. A read is a `GET` or `HEAD` request with no body, and anything else is a write.

*Entries.* Each entry begins with a host, written as it would be in `allowedDomains`, and may continue with a path that uses the filesystem's globs. Before comparing, srt decodes the path, ignores letter case and drops the query. The ask and deny lists are written more loosely than the allow lists. In them a host may take `*` anywhere, as in `*-upload.example.com`, and a `*` in the path also matches `/`, since one segment can hold `%2F`. An entry normally covers everything beneath it. The exception is a glob in an allow list or in an `unless` clause, which matches exactly.

*Precedence.* When several entries apply, a deny wins over an ask, and an ask wins over an allow. This differs from srt's file rules, where `filesystem.allowRead` re-allows reads inside a denied region. A network `allowRead` does not reopen `denyRead`, so an exception has to be written in the deny entry's `unless`.

*Callbacks.* Two parts of the system depend on code from a program that uses srt as a library. `network.ruleCallbacks.ask` answers the requests that are asked about, and `ruleCallbacks.holds` judges an entry's `when` condition. If these callbacks are absent, both are refused.